**When you can't clear a Bash wildcard warning in Claude Code**

Some warnings about an early `*` in a `Bash` allow rule, such as `Bash(git * main)`, have to be passed along to someone else because the rule isn't yours to fix. Two labels tell you so: `From enterprise managed settings` in the rule's `/permissions` details, and `managed policy settings` as the parenthesized source in the full warning text. Either label means Claude Code loaded the rule from managed settings, so send the warning to the person who maintains them.